Some bedtime stories from a children's story generator end abruptly, and its developer wants to print why each Claude response stopped and how long it was. Knowing the API's field names, they type `response.stop_reason` in C#, and the compiler rejects it.

The Claude API sends fields in snake_case, with lowercase words joined by underscores. The C# SDK exposes each as a property in PascalCase, with every word capitalized and the underscores removed. `stop_reason` becomes `StopReason`, and `output_tokens` becomes `OutputTokens`, read from `Usage`:

```csharp
Console.WriteLine(response.StopReason);
Console.WriteLine(response.Usage.OutputTokens);
```

Whenever the wire field name is known, the approach is to write the PascalCase property and compile. Probing `Anthropic.dll` for the snake_case string does not help, because the `strings` command does not surface those names.